**Question:** Migrating off `read:org_audit` for Claude. Will a single new key from admin.claude.com also let me list members and invites?

**Answer:** One key isn't enough for that. When a cross-organization key under Centralized Management replaces a key that has the `read:org_audit` scope, select these four scopes instead:

* `read:compliance_activities`
* `read:compliance_user_data`
* `read:compliance_org_data`
* `read:rbac_groups`

To read members, invites, or custom roles, you also create a `read:members` key in each organization.

The cross-organization key is created on the API keys page of admin.claude.com, under **Identity and access**, and a key with Compliance API scopes needs a parent organization owner. The parent organization must be enrolled in Centralized Management and include a Claude Enterprise organization.